The course quiz in "Deploying Claude Enterprise with confidence" on Claude Academy is the only quiz in that course, labeled "Quiz 1 of 1". Its listed length is 10 minutes. It comes after the lesson "When a new product arrives", and the item that follows it is the completion badge, which is the last entry in the course outline.